Bringing ideas to life "so quickly and simply" is how Reid Robinson described one Claude feature, adding that it was among the first things he had seen do so. Robinson, Lead Product Manager of AI at Zapier, was talking about artifacts. Anthropic's case study on Zapier names artifacts, together with Claude's features and sophisticated reasoning capabilities, as what distinguished Claude when Zapier selected it.